**Glossary: terms in the preserved-thinking self-test**

These terms describe `drop_block_probe.py --self-test`, a Python check for Claude models with preserved thinking (Claude Fable 5.2, Claude Mythos 5.2, Claude Fable 5.1, Claude Mythos 5.1, Opus 5.5+, Sonnet 5.5+ and Claude Haiku 5.5). On these models a `thinking` block's `signature` must match the conversation that is sent back with it. The self-test breaks one conversation deliberately, because measurements of breakage deserve trust only after the API has visibly reported a known break.

**Mint.** The first request: a one-turn conversation whose purpose is to produce a thinking block.

**Honest replay.** The minted conversation sent back unchanged as turn two. A passing run shows `input_transformations: []` here.

**Edited replay.** The same conversation with its first user message changed. A passing run shows exactly one entry, of the form `{"type": "thinking_dropped", ...}`, with `reason: "prefix_binding_mismatch"`.

**Diagnosis header.** The header in which the API names the shape of the edit. On the Claude API, the edited replay should produce one that names `pattern=first_message_rewritten`.

**Error mode.** The variant selected with `--mode error`. Here the edited replay is expected to fail with a 400, and no `thinking_dropped` entry is expected:

```text
python3 shared/preserved-thinking-migration/drop_block_probe.py --self-test --model <the target model id> --yes --mode error
```

**`NOT WIRED`.** The message the probe prints, together with exit code 1, when the edited replay comes back with no drop. It means the check is not running for this request. Measurement stops at that point, since any figure gathered afterwards would carry no meaning.